# How to Work with a Single Salesforce Record over REST

These steps follow the Salesforce API reference in the salesforce-api skill of Anthropic's claude-tag-plugins repository. Paths are relative to `/services/data/vXX.0/`, and `{type}` is an sObject (Salesforce object) name such as `Account`.

**1. Create it.** Send a map of field names to values to `POST /sobjects/{type}`. The response has the shape `{id, success, errors}`.

**2. Read it.** Call `GET /sobjects/{type}/{id}`. Pass a comma-separated `fields` list to narrow the result, or omit it to get every field.

**3. Follow its relationships.** `GET /sobjects/{type}/{id}/{relationshipName}` returns the child records or the parent record, and no SOQL query is required.

**4. Update it.** `PATCH /sobjects/{type}/{id}` answers with `204 No Content`.

**5. Address it by external ID when that is the key you hold.** `GET`, `PATCH` and `DELETE` all work on `/sobjects/{type}/{extField}/{extValue}`. The `PATCH` is an upsert: `201` means a record was created, `200` means one was updated, and the body includes `"created"`. If the external ID is not unique, the status is `300` and the matching records come back. Append `?updateOnly=true` to make sure nothing new is created.

**6. Delete it.** `DELETE /sobjects/{type}/{id}` returns `204`. This is a soft delete, and the record stays in the recycle bin for about 15 days.

**7. Check what changed.** `GET /sobjects/{type}/updated` and `GET /sobjects/{type}/deleted` list the IDs updated or deleted between `start` and `end`. Both values are ISO-8601, they can be at most 30 days apart, and they can be at most 30 days old.